# Test plan: a client for programmatic tool calling

This plan covers a client that runs tools for `claude-opus-5-6` on the Claude API, where some calls come from Python that Claude executes in a code execution container. The feature requires the code execution tool at `code_execution_20260120` or later. The base fixture is a programmatic call:

```json
{
  "type": "tool_use",
  "id": "toolu_xyz789",
  "name": "query_database",
  "input": { "sql": "<sql>" },
  "caller": {
    "type": "code_execution_20260120",
    "tool_id": "srvtoolu_abc123"
  }
}
```

| Case | Setup | Expected result |
|---|---|---|
| Classify a call from code | The fixture as shown | The client reads `caller.type` and marks the call programmatic. |
| Classify a direct call | `caller` is `{"type": "direct"}` | The client marks it direct and does not look for `tool_id`. |
| Link call to run | Add a `server_tool_use` block with `id` `srvtoolu_abc123` | The client pairs the two blocks by comparing that `id` with `caller.tool_id`. |
| Mixed versions | Request uses `code_execution_20260521`; the tool's `allowed_callers` lists `"code_execution_20260120"` | The tool is satisfied. The opposite pairing works too, because the values are interchangeable. |
| Tag under the newer version | Request declares `code_execution_20260521` | `caller.type` still reads `code_execution_20260120`. |
| Continuation without container | Answer a pending call and omit the container ID | The API rejects the request. |
| State across requests | Send the ID from the earlier response's `container` field | State is kept. |
| No reuse | Start a request with nothing pending and no ID | A new container is created. |

The last three cases reflect that programmatic tool calling shares its containers with the code execution tool. The ID is optional for keeping state and compulsory while a call awaits its result.